Stopping Anthropic's emails to Claude Enterprise members about new features, tips, and occasional offers takes two actions: flip a switch off, then choose "Turn off" in the dialog that appears. Resuming them takes one action, flipping the switch on, and no confirmation follows. An Owner or Primary Owner finds the switch under "Anthropic support and updates" ("Anthropic updates" in some organizations), where it is labeled "Email updates from Anthropic."